A tool handler that only ever sees schema-checked arguments is available for the Claude API's beta tool runner in TypeScript. The developer describes the input as a Zod object, annotating fields with `.describe()`, and writes an async `run` function whose return value becomes the tool result. The runner validates the input before calling `run`. The helper that combines these pieces is `betaZodTool` from `@anthropic-ai/sdk/helpers/beta/zod`, and its output goes into `tools`.

```typescript
const getTide = betaZodTool({
  name: "get_tide",
  description: "Get the tide state for a harbor",
  inputSchema: z.object({ harbor: z.string().describe("Harbor name") }),
  run: async ({ harbor }) => `High tide at ${harbor}`,
});

const runner = client.beta.messages.toolRunner({
  model: "claude-opus-5-6",
  max_tokens: 64000,
  tools: [getTide],
  messages: [{ role: "user", content: "What is the tide at Brest?" }],
  stream: true,
});
```